**I'm the primary owner. How do I switch on Enterprise analytics?**

*My data team keeps asking me to "enable the API" for Claude Enterprise. I rarely touch settings, so what do I actually click?*

Everything happens on one page in claude.ai, and only you as primary owner can do it:

1. Open **API** under **Organization settings** (https://claude.ai/admin-settings/api-access).
2. Turn on the **Analytics API** toggle.
3. In the **Keys** section, click **Create key**.
4. Give the key a name and select the `read:analytics` scope.
5. Click **Create**.
6. Copy the secret that is displayed and store it in your secrets manager.

The result is an Analytics API key, the credential your team uses to call the Claude Enterprise Analytics API.